**`subject` vs `provider.signed_principal` on an AWS flagged message: what's the difference?**

Both belong to the `federated_actor` that the beta Safety Cases API returns as a flagged message's sender on Claude Platform on AWS. `provider.signed_principal` is the ARN of the IAM principal, and AWS signs that value. `subject` is the caller's identifier, and it comes with a caveat: when it's a role session's ARN, the caller might have picked the session name.

A session name that looks like a username therefore doesn't prove who sent the message. Use `provider.signed_principal` to identify the IAM principal, and use your own logs of message IDs to find the person who wrote the prompt.